**`stop_reason` on advisor blocks**

`stop_reason` appears on both `advisor_result` and `advisor_redacted_result` blocks, which the advisor tool returns in the beta Claude Messages API (`POST /v1/messages`). It is a string or null and gives the stop reason of the advisor sub-inference, meaning the advisor model's own generation. Its values are the same ones used by the top-level message `stop_reason`. For an `advisor_result`, the value `max_tokens` signals that the advisor's output was truncated, either at the tool's `max_tokens` value or at the advisor model's policy cap.